**List Slack Workspaces and Terraform imports**

List Slack Workspaces is the Claude Tag API endpoint that returns the `slws_` ID needed to import a Slack workspace into Terraform. The import mirrors a channel import. Add an `import` block whose `to` is an `anthropic_beta_claude_tag_slack_workspace` address and whose `id` is the `slws_` ID. Then run `terraform plan` with `-generate-config-out`, review the generated settings, and run `terraform apply`. The Claude Tag API is in beta and available to Claude Enterprise organizations only.